**Our pinned PAC script was briefly unreachable this morning. It's back, but commands like `npm` in Claude Desktop on 3P tasks still skip the proxy on one Mac. Will that fix itself?**

Not until the sandbox next starts. On macOS and Windows, the sandboxed shell, where the agent's task commands execute, gets its own copy of the script in `egressProxyPacUrl` through a separate download when the sandbox starts. If that download fails, or returns something other than a PAC (proxy auto-configuration) script, such as a sign-in page, the shell connects directly.

For a pinned script, the download isn't retried before the next sandbox start. Quit and reopen Claude Desktop on the affected device once the script is reachable. Pinning requires Claude Desktop 1.44121.1 or later.